Daily token totals for a single Claude Platform workspace, from September 1 to September 8, 2026, take a time range, a `"1d"` bucket width, a workspace filter and a grouping. In Python with the Anthropic SDK, the loop then reads three fields from every row:

```python
import anthropic

client = anthropic.Anthropic()

for row in client.beta.organization.analytics.usage.list(
    starting_at="2026-09-01T00:00:00Z",
    ending_at="2026-09-08T00:00:00Z",
    time_bucket_width="1d",
    workspace_ids=["wrkspc_01JwQvzr7rXLA5AGx3HKfFUJ"],
    group_by=["workspace_id"],
):
    print(row.starting_at, row.group.workspace_id, row.usage.total_tokens)
```

The method doing the work is `client.beta.organization.analytics.usage.list`, part of the Usage and Cost Analytics API.